**Q: I look after Claude Tag for our company, and Claude keeps complaining in Slack about permissions it doesn't have. Is there one common cause, and will fixing it wipe our configuration?**

Usually there is one cause. Most Slack app permission errors in Claude Tag appear because Claude now needs a Slack permission that wasn't part of the Claude app when your workspace approved it. For those errors, a Slack workspace admin re-approves the Claude app from Claude for Slack (https://claude.com/claude-for-slack), which grants the current permission set. Your existing settings carry over, and nothing else changes. Not every error in this family works that way. If Claude says only Slack workspace admins can link the workspace, the sender's Slack role is the problem, and a workspace admin needs to send `@Claude connect` instead.